Literature reviews grow over time, and a paper found a week later should not mean uploading the whole set again. To keep iterating on Claude's map of the debate, adding one paper and redrawing while the rest stay in place, ask Claude to turn the inline map into an artifact. The artifact version remains live for continued work throughout the review.